Placing elements through PowerPoint XML depends on knowing how large the slide is in EMUs, the measuring unit of the OOXML format. A slide 13.333 inches wide spans 12192000 EMUs, and one 7.5 inches high spans 6858000 EMUs. The pitch-deck skill's PowerPoint XML reference, part of the Pitch Agent plugin in the anthropics/financial-services repository, lists these figures under the heading "Common Slide Dimensions (16:9)".